Budgeting for a Claude API application that looks up current information means adding a per-search charge to the usual token bill. An application that runs 2,000 billable searches pays $20 USD in search fees, plus standard token costs for the search-generated content. That figure comes from the web search tool's rate of $10 USD for every 1,000 searches.